The dcf-model skill in the model-builder plugin of Anthropic's financial-services repository flags two special cases for the weighted average cost of capital (WACC). The first is a net cash position: if cash is greater than debt, net debt (total debt minus cash and equivalents) is negative, the debt weight may be negative too, and the WACC calculation adjusts accordingly. The second is a company with no debt, for which WACC is simply the cost of equity.